Suppose you want Claude to total a column in a CSV, count the rows that match a condition, group records by a field, or filter by date. Pasting the table into the prompt makes the whole table input on every request. The better route on the Claude API is to keep the data out of the prompt and let the model compute over it: upload the file through the Files API and give Claude code execution to query it.